**Querying messages, tasks and dashboards in parallel**

Someone whose information is split among a chat tool, a task tracker and a web dashboard can have Claude query all three in parallel. Tool data arrives through connectors, for example for Slack and Notion, while content in browser tabs is read by way of Claude in Chrome. The Claude workspace that brings these two access routes together is called Cowork.